One tempting edit leaves an async tool's late result alone in its `user` message and gives the introductory text a new `user` message just above it. The Claude Messages API rejects the edited request for the same reason as the original. It merges the two adjacent messages, and the text is again in front of the late result (a `tool_result` that follows the call's earlier `status: "running"` result). The 400 error `` `tool_result` blocks must come before other content `` persists until the text follows the results or is removed.